**Giving a verifier only the final argument**

A problem statement and a clean final argument are all that a verifier should receive when checking a competition proof, with no view of the route the solver took. To produce that input, just three parts of each solver's output are kept: Method, Proof and Answer. Thinking blocks are deleted, along with backtracking, false starts and exploratory phrases such as "Hmm", "Actually wait..." and "Let me try...". This cleaning, done ahead of every verification, is prescribed by the math-olympiad skill in Anthropic's claude-plugins-official repository.